**I've brainstormed a dozen ways to spend less on the Claude API. How do I sort the list?**

*Everything from caching to swapping models is on my whiteboard, and I can't tell what belongs together.*

Make two columns. The first holds the "free wins", levers that lower what you pay without lowering output quality: prompt caching, input-token hygiene, loop hygiene, output-token hygiene and batch processing. The second holds the "tradeoffs", levers that exchange cost for intelligence: budgets, effort, model choice and multi-model architectures. Then work the columns in that order, because the sequence matters. Free wins go first. Tradeoffs go last, since each one changes what the model can do, and pushing one too far costs quality that the free wins never touch.